**Three ways to present one project: the Skill 8 formats compared**

In the Bio-Research plugin's scientific-problem-selection skill, Skill 8 (Integration and Synthesis) has researchers prepare three communication formats for the same project.

| Format | Length | Structure |
|---|---|---|
| Presentation | 3 slides, 5 minutes | One theme per slide |
| Written summary | 1 page, about 250-300 words | Four paragraphs |
| Elevator pitch | 1 minute | Four fill-in lines |

The presentation opens with The Opportunity: the setting, the problem statement, one key figure or schematic, and why the work matters. Your Approach follows with the new angle, key experiments or analyses, feasibility and decision tree highlights. Impact and Timeline ends the talk with what will be learned or enabled, success metrics, milestones and the researcher's advantage. The design advice is minimal text (bullets are fine), strong visuals, a story instead of a catalog of facts, and visible passion.

The written summary could also serve as an abstract. Setting and problem take 2-3 sentences, approach and novelty take 3-4, the case for why it will work (risk mitigation and the researcher's advantage) takes 2-3, and impact and timeline take 2-3.

The pitch is the shortest, and it comes as a template:

- "I'm working on [problem] because [why it matters]"
- "Current approaches are limited by [gap]"
- "My angle is [approach] which is novel because [what's new]"
- "This will [impact] and I have [advantage]"

All three formats run from the problem through the approach to the impact. For the pitch, Skill 8 adds an instruction to practice until it is natural, passionate and memorable.